`limit` is an optional numeric query parameter on the beta List Agents endpoint for Claude Managed Agents on Amazon Bedrock. It sets the maximum number of results on one page. When it is left out, the endpoint uses 20, and the highest value it allows is 100. This request asks for the largest possible page:

```
GET /anthropic/v1/agents?limit=100
```